**Q: What tools does the re:Invent 2025 long-horizon coding agent demo check for during onboarding?**

The onboarding flow in the CLAUDE.md of Anthropic's archived riv2025-long-horizon-coding-agent-demo repository has Claude Code check five tools first and report which ones are ready:

```bash
aws --version        # AWS CLI v2
docker --version     # Docker
cdk --version        # AWS CDK
gh --version         # GitHub CLI
node --version       # Node.js 18+
```

When any of them is missing, Claude Code is to tell the user what to install before going further. The next step is a question to the user: "Would you like to deploy the Canopy demo app, or create a new project?" Deploying Canopy is Path A, and creating a new project is Path B.